**Projects in Claude**

Projects is a feature of Claude that can streamline a person's workflow by making conversations more organized and efficient. Claude Academy teaches how this works in "Intro to Projects," one of its "Start here" resources for Claude. Projects also appear among the topics of Claude 101, which covers them alongside artifacts, skills, and connected tools.